# Code review: a blanket retry around Admin API workspace requests

This Python helper wraps workspace create, update, and attach requests for customer-owned storage (your own bucket) under Enterprise Frontier Safeguards, a beta feature of Claude Platform. `send` is the team's own function, which raises an exception on an error response.

```python
def send_with_retry(send, request, attempts=3):
    for _ in range(attempts):
        try:
            return send(request)
        except Exception:
            continue
    raise RuntimeError("request failed")
```

**Blocking: creates can be duplicated.** After `workspace_created_incomplete`, the workspace exists already. This loop would send the create again and produce a second workspace. Stop at that error and act on the response's message, which usually directs you to update the workspace given in `error.details.workspace_id`.

**Blocking for some organizations: the update isn't always right.** In an organization with Legacy Zero Data Retention (ZDR), a message that says to update the workspace calls for a different action: archive that workspace and create a new one.

**Needs a change: the message is thrown away.** When a response reports that some changes might have been saved and others not, resending the same request is correct, and saved changes aren't repeated. The message can require a step beforehand, though: setting `safeguards_storage` to `none`. That field is `safeguardsStorage` in Java and PHP and `SafeguardsStorage` in C# and Go.

**Suggestion: offer a fallback for attach.** If the attach request refuses the bucket in `transcripts_storage`, the caller can send the request without that field. Make the result visible to the caller, because an accepted fallback attaches `safeguards_storage` alone.